**Q: Brand-new CA, brand-new server cert, Claude Enterprise MCP tunnel. Which goes first?**

The certificate authority (CA) goes first. Requests through the tunnel fail unless the CA that issued the server certificate is active on that tunnel, so deploying the certificate ahead of its CA breaks traffic.

With your own certificates, the sequence is:

1. Have an Owner add `ca.crt` to the tunnel, and compare its fingerprint with your local file.
2. Wait 1 minute, because a new CA can take time to apply.
3. Continue your task: check the server certificate from that CA, and deploy it if it passes.